# Worked example: catching bad skill names in the Python Agent SDK

A Python service builds its `skills` list from a configuration value. In the Claude Agent SDK, that list names the skills (`SKILL.md` files found on disk) that Claude can invoke. Since Python Agent SDK 0.2.129, `query()` checks the list and rejects it before the Claude Code process starts if any entry can't work as an exact skill name. Earlier Python releases skipped the check, as did TypeScript releases before 0.3.221.

```python
import asyncio
from claude_agent_sdk import query, ClaudeAgentOptions


async def run(skills):
    try:
        options = ClaudeAgentOptions(skills=skills)
        async for message in query(
            prompt="Check this project for security issues", options=options
        ):
            print(message)
    except ValueError as error:
        print(error)


asyncio.run(run(["docs:*"]))
```

The Python SDK signals the rejection with a `ValueError` that states the rule the entry broke. Left uncaught, the list `["docs:*"]` produces:

```text
ValueError: Invalid skill name 'docs:*': wildcard-suffix names are not allowed; list each skill by its exact name.
```

Other entries that cause a rejection include these:

| Entry | Problem |
|---|---|
| `""` | The name is empty |
| `"pdf,docx"` | The name contains a comma |
| `"pdf(all)"` | The name contains parentheses |
| `" pdf"` | The name is padded with whitespace |
| `"*"` | The name is a bare wildcard |

Control characters inside a name also trigger it.

Splitting the string `"pdf, docx,"` on commas yields two of these faults at once: a padded `" docx"` and an empty final entry. For an empty name, Python reports `Skill names must be non-empty strings`, and the TypeScript SDK gives the same words with a closing period. The corrected call is `run(["pdf", "docx"])`.